An engineer on an internal tools team has her Mac app joining Zoom meetings as an attendee. Now managers want to start their own meetings from it, and she asks what else the host side needs. According to the macOS Meeting SDK reference in the Zoom plugin, found in Anthropic's knowledge-work-plugins repository, the extra piece is `ZOOM_ZAK`, the host authorization token. Its requirement is listed as "Host start", meaning it is needed when a host starts a meeting.

She won't find it beside the SDK key and secret under App Credentials in Zoom Marketplace. The reference says `ZOOM_ZAK` is obtained through the Zoom REST API token flow. For the manager flow she also sets `ZOOM_ROLE`, the signature role, to `1` for host and supplies `ZOOM_MEETING_NUMBER`, the meeting identifier.